**Human accountability and ISO 42001 in Jason Clinton's guide**

Jason Clinton's CISO guide to agentic AI says human accountability is part of the workflow for Governance, Risk, and Compliance agents, because deliberately accepting risk is an act performed by humans with the authority to accept it. If an organization has ISO 42001 or something like it, with a live risk register and an executive risk council behind it, agent output lands somewhere: re-scores reach the people who can accept them, and flagged vendor terms reach the people who negotiate them. Clinton, Anthropic's Deputy CISO, adds that for organizations with ISO 27001, adding 42001 is often an incremental addition with the current auditor.